**Q: Why would a law clinic bother putting Claude into intake, of all things?**

The client-intake skill of Anthropic's legal-clinic plugin (in anthropics/claude-for-legal) gives its own rationale: it calls intake one of the biggest bottlenecks in clinics. By its account, a student might spend 45 minutes interviewing, another hour writing the interview up, and more time spotting the issues, all while the waitlist grows.

To address that, the skill does four things: it structures the conversation, produces the write-up, spots issues across practice areas and flags conflicts. The stated aim is that the student's time "goes to analysis, not transcription."